A bioinformatician submits a folding step, watches it never start, and later finds it ended for running out of time. In the Binder Gauntlet cluster troubleshooting table (Anthropic's anthropics/life-sciences repository), this is a pod that sits `Pending` before the Job ends `DeadlineExceeded`; a Job's deadline counts waiting time. Three causes are likely: no free GPU of the kind selected, a node selector or toleration that matches no node, or a used-up namespace quota. The check has to happen while the pod is still `Pending`:

```
kubectl --context <ctx> -n <ns> describe pod <pod-name>
```

The Events section of the output names the reason. Depending on what it says, she fixes the selector or tolerations in `TOOLS.md`, waits for quota, or asks for fewer GPUs at once.